**`support_contact_always_include_admins_owners` and `support_contact_designated_groups`**

Alongside `support_contact_mode`, the `updates` array of a `claude_organization_settings_updated` activity in the Compliance API feed (`GET /v1/compliance/activities`) has these two support contact update types. `support_contact_always_include_admins_owners` records a change to the always-include-admins-owners setting, with boolean values. `support_contact_designated_groups` records a change to the designated groups setting, with arrays of strings. For both types, `current_value` and `previous_value` are optional and nullable.

```json
{
  "type": "support_contact_always_include_admins_owners",
  "current_value": true,
  "previous_value": false
}
```